**I'm new to all this. In everyday terms, which parts of my Wealthbox CRM can I handle through Claude once the connector is added?**

The Wealthbox connector for Claude reaches several everyday areas of the CRM. For people, you can search and update contacts, and you can review existing notes or add new ones. For deals, you can track opportunities across your pipeline. On the work-management side, the connector lets you manage projects and workflow templates, and look up or create tasks. For scheduling, you can check the calendar events and meetings tied to any client. An advisor getting ready to see a client could, for example, find the contact, read the notes, check the related meetings and then create a follow-up task, all from inside Claude.